A wrong organization ID on AWS KMS, a wrong organization label on Google Cloud KMS, or a wrong organization tag on Azure Key Vault can each fail the check that runs when a customer-managed encryption key (CMEK) is added on claude.ai. Troubleshooting starts from the verification failure causes for whichever service holds the key. On claude.ai, the failed check is reported as "The encryption key couldn't be added."